**Sending data work to someone at another company**

Sometimes the audience for a dashboard or data story isn't a coworker. If that work was built in Claude, its audience doesn't have to stop at the edge of the creator's organization. Items made with Claude Data (Pro, Max, Ultra, Team, and Enterprise plans) can go to outside recipients too. They stay private until their creator opens them and uses "Share."